# Field guide: showing an agent's work on screen

A Claude Managed Agents session produces an event stream, and the app decides how to display it. Four chat quickstarts in Anthropic's claude-quickstarts repository show different techniques.

**Streaming text.** The `chat-sdk/` research analyst, built with Vercel's Chat SDK, searches the web and streams its final brief token by token over the same held response, using session `event_deltas` previews. A live feed lists the tool calls. The conversation ID is the session ID, no third-party credentials are needed, and swapping the adapter moves the same handler to Slack, Teams, Discord, Telegram, or WhatsApp.

**Streaming without a framework.** The `roadtrip-planner/` app plans national park road trips in a Next.js chat built directly on a session, with no chat framework and no database. It passes `event_deltas` tokens through a thin SSE (server-sent events) proxy. The same screen shows three more API features: vault credentials injected at a header or in a JSON body with `injection_location`, a per-session model override with `agent_with_overrides`, and a `multiagent` coordinator that hands its draft to a reviewer agent on the same event stream.

**Tool cards.** In `assistant-ui/`, `bash` appears as a terminal, `web_search` as source cards, `edit` as a diff, and the client-executed `show_chart` as a chart. Because bash is `always_ask`, every command parks the session behind an inline Allow/Deny gate, and the gate survives a reload.

**Interactive charts.** The `copilot-kit-ag-ui/` finance assistant runs in a CopilotKit chat over the AG-UI protocol. The upstream `@ag-ui/claude-managed-agents` adapter maps threads to sessions and streams replies. Custom tool calls become inline payoff timelines, growth projections and budgets, with sliders that recompute client-side.